A management consultant holds long working sessions with AI assistants and is tired of repeating what he said an hour earlier. He wonders whether this mattered to companies choosing a tool. It did at GitLab. Anthropic's Claude Enterprise case study on GitLab names Claude's expanded context window, the amount of material a model can take into account at once, as a key advantage that allows more natural and context-aware conversations.

Taylor McCaslin, GitLab's product lead for AI and ML tech, described the experience: "It's a game-changer. I can have extensive conversations with Claude while maintaining the context of the entire chat." The case study adds that Claude's advanced capabilities and human-like communication style influenced GitLab's decision to adopt the Claude Enterprise plan.